# Connect token or setup token? A side-by-side comparison for Claude Enterprise MCP tunnels

An Owner (Owner or Primary Owner) can issue two kinds of token from an MCP tunnel's page in claude.ai. They grant different powers, and a Docker Compose deployment doesn't always need both.

| | Connect token | Setup token |
| --- | --- | --- |
| Where | **Connect tokens** > **Create connect token** | **Setup tokens** > **Create setup token** |
| Inputs | A name and a lifetime under **Expires in** | A name; optionally 7 days under **Expires in** |
| Lifetime | The one selected | 1 day, unless 7 days is selected |
| Displayed | Once | Once |
| Warning | Any tunnel client connecting with it can receive any request for the tunnel | Its holder can add or revoke a CA on the tunnel |
| Skipped | No | Yes, when the engineer uses their own certificates |

The setup token exists because of certificates. The stack's proxy, `mcp-proxy`, must hold a server certificate issued by a certificate authority (CA) that the tunnel trusts. The stack includes a setup component that can generate the CA and the certificate, and it then registers the CA through the tunnel certificate API, using the setup token. That API is in beta. An engineer who supplies the certificates has no use for the token, so the engineer tells the Owner beforehand whether one is needed.

With the connect token, the Owner has one extra duty: writing down when it expires, so that expiry dates can be tracked.

Both tokens reach the engineer the same way, through the organization's secrets manager. The tunnel ID and domain, which the engineer also needs, are simply handed over.